Your hosting option decides whether Microsoft has to be party to a Business Associate Agreement (BAA) before protected health information goes to Claude through Microsoft Foundry. A deployment hosted on Azure calls for a BAA with Microsoft. Every deployment, whichever option it uses, calls for a BAA with Anthropic plus the HIPAA configuration turned on for its Azure subscription. Meeting these requirements makes Claude in Microsoft Foundry an eligible service for HIPAA readiness, an arrangement that leaves out Claude Code sessions run through Foundry.